To see which directory connectors an organization has blocked, with the latest blocks at the top, a caller of Anthropic's beta organization API sends this request:

```
GET /v1/organizations/connector_request_blocks
```

What comes back is the organization's Connector Request Blocks, each of which blocks a single directory connector, sorted most recently set first. The endpoint's name is List Connector Request Blocks.